Documents in an internal knowledge base may have no web address, only an ID. Claude can still cite them through the Claude API, because the origin label on a search result accepts any string that stays stable. That label is the `source` field of the `search_result` block, shown here with an internal identifier:

```json
{
  "type": "search_result",
  "source": "kb://article-1234",
  "title": "Article Title",
  "content": [{"type": "text", "text": "Article text"}],
  "citations": {"enabled": true}
}
```